A solo developer named Tomás has a working agent prototype on his laptop and no idea how to turn it into something that can run reliably for many users. He goes looking for a conference talk that walks through the jump from prototype to deployment.

The Code w/ Claude 2026 session titled "How to get to production faster with Claude Managed Agents" covered that topic: how to build and deploy a production-grade agent at scale using Managed Agents on the Claude Platform. According to Anthropic's session description, Managed Agents handles secure infrastructure, state management, permissioning, and the reworking of agent loops for every model upgrade, work that developers used to spend development cycles on. Tomás can watch the recording from the session's page on claude.com, at https://claude.com/code-with-claude/session/sf-how-to-get-to-production-faster-with-claude-managed-agents.